# Recipe: a "live output" switch in Java, Ruby and C#

**Problem.** An application using the Claude SDK tool runner (beta), the helper that runs tools and repeats API calls for you, has a setting that chooses between live output and complete messages. Where does the branch go?

**Approach.** In Java, Ruby and C#, streaming is requested through a method on the runner, so the branch belongs after construction.

**Java.** One builder chain serves both modes. Iterating `runner` gives `BetaMessage` objects, while iterating `runner.streaming()` gives a stream per turn, each of which should be closed. `calculateSum` is your tool and `live` is the setting.

```java
BetaToolRunner runner = client.beta().messages()
    .toolRunner(MessageCreateParams.builder()
        .model(Model.CLAUDE_OPUS_5_6)
        .maxTokens(1024)
        .addUserMessage("What is 15 + 27?")
        .addTool(calculateSum)
        .build());

if (live) {
    for (StreamResponse<BetaRawMessageStreamEvent> stream : runner.streaming()) {
        try (stream) {
            stream.stream().forEach(event -> IO.println("event: " + event));
        }
    }
} else {
    for (BetaMessage message : runner) {
        IO.println(message);
    }
}
```

**Ruby.** Build the runner with `client.beta.messages.tool_runner`, passing `model:`, `max_tokens:`, `tools:` and `messages:` and no stream parameter. The live branch matches on event class:

```ruby
runner.each_streaming do |stream|
  stream.each do |event|
    case event
    when Anthropic::Streaming::TextEvent then print event.text
    when Anthropic::Streaming::InputJsonEvent then print event.partial_json
    end
  end
end
```

**C#.** For a runner from `client.Beta.Messages.ToolRunner`, the live branch uses two `await foreach` loops, because `runner.Streaming()` yields an inner stream for every API call. Two checks narrow an event to a content block delta and then to text:

```csharp
await foreach (var stream in runner.Streaming())
{
    await foreach (var streamEvent in stream)
    {
        if (streamEvent.TryPickContentBlockDelta(out var deltaEvent)
            && deltaEvent.Delta.TryPickText(out var textDelta))
            Console.Write(textDelta.Text);
    }
}
```